Suppose an incident thread was already open when Sentry was connected to Claude Tag, and you want Claude to bring in a stack trace there. Mention Sentry by name when you ask Claude, since that is what an existing thread requires. A thread started afterward, in a channel where the connector is on, needs no such step and gets the Sentry connector automatically.